The owner of a bike repair shop opens a new promotional graphic and finds a generic landscape with clouds and hills where his refurbished touring bike should appear. The photo was uploaded, so he wonders what went wrong.

The social-content-engine skill in Anthropic's small-business plugin describes this failure. Uploading a photo to Canva starts a job with a `job_id`, and the finished image gets its own `asset.id`. If Claude doesn't wait for the upload job to complete and passes the `job_id` instead of the `asset.id` into the autofill data (the values that fill a template's fields), the design renders a placeholder landscape instead of the product photo. Canva raises no error.

For that reason the skill tells Claude to verify that every image field has a confirmed `asset.id` before calling `POST /autofills`.